**Getting the TypeScript SDK to find your browser members**

The Anthropic TypeScript SDK looks on the prototype to learn which browser actions, called members, a custom driver implements. For that reason, a driver for the beta browser toolset must define its members as methods on the `BetaAbstractBrowserToolset20260801` subclass rather than as arrow-function fields. Naming needs care in one place as well: the member called `type` is written with a trailing underscore in TypeScript, as `type_`.